**Q: What's a "resource" in MCP? Compute, like CPU or memory?**

It has nothing to do with compute. In the Model Context Protocol (MCP), the open standard behind Claude's connectors, resources are data that Claude can access. Files, documents and records are the standard examples. A resource is one of three forms in which an MCP server exposes its capabilities to Claude. Tools, by contrast, are actions that Claude performs, like search, create and modify, and prompts are predefined interactions for specific tasks. If your server makes a set of documents available to Claude, those documents fit the resource category.